Aisha is hand-writing tool definitions so that Claude can save notes and run shell commands in her build-automation project, and she is debating what to call each parameter. For these two capabilities she can skip the design work by using client tools on Claude Platform, of which memory and bash are two examples.

A client tool has the same shape as a custom tool, but Anthropic publishes its schema and trains Claude on it. The schema is built into Claude, so Aisha does not define it. What she keeps is the job of execution. Server tools such as web search run on Anthropic's infrastructure, whereas client tools run where her code runs. For bash, her application operates the shell. For memory, she provides the storage, and four of the SDKs ship a helper for it.